**Can someone without Admin run the test-and-publish steps for our Linked billing app?**

*I'd like to hand this to a teammate who has the Billing role, since it's a billing feature.*

The name is misleading here. Managing test users and publishing a Linked billing app (a beta feature of Claude Platform) both require the Admin role in your organization, so that work has to go to an Admin. There is a second prerequisite as well: the app must already be set up for Linked billing.

Your teammate's Billing role counts elsewhere. A test user links an organization in which they hold the Admin or Billing role, so an Admin could add them to the app's **Test users** list and they could try linking.